**I'm debugging and want each Claude failure to surface right away in PHP. Must I add a flag to every single call?**

One setting on the client is enough. The Anthropic PHP SDK accepts request options when the client is constructed, and those become the default for all requests. Setting `maxRetries` to 0 there turns automatic retries off:

```php
use Anthropic\RequestOptions;

$client = new Client(requestOptions: RequestOptions::with(maxRetries: 0));
```

Calls made through this `$client` are attempted once. Without the setting, the SDK would retry connection errors, timeouts, 408, 409, 429 and 5xx responses up to two times before giving up. Remember the `use Anthropic\RequestOptions;` import so that the short class name resolves.